**Q: I spotted something called Claude Duet on the plan comparison. Which plans have it, and can anyone on those plans use it?**

Claude Duet is marked as new on Claude's pricing page. It is included on the Pro, Max and Ultra individual plans and on the Team plan. The Free plan doesn't have it. On both Enterprise plans, self-serve and sales-assisted, Claude Duet is listed as a private beta instead of a regular included feature.

Being on an eligible plan isn't the only condition. Anthropic notes that Claude Duet availability depends on your billing country, and that note accompanies both the individual and the organization plan comparisons.